Claude's customer-managed encryption keys (CMEK) setup with Azure Key Vault requires three Azure permissions. You must be able to create keys in the key vault, to assign RBAC (role-based access control) roles on that vault, and to create service principals in your Entra tenant. The last permission comes from the Application Administrator role, the Cloud Application Administrator role, or an equivalent custom role.